**Q: As long as the figure description doesn't contain the literal answer, it can't spoil the question. True?**

That belief is mistaken, according to the output guidance of Anthropic's k12-check-for-understanding skill for building math checks. The guidance says an item is given away when the description names the property the question asks for: the count, the position, the identity or the comparison. This happens whether or not the answer itself appears in the text.

Consider a question about what a coin is worth. Describing the figure as "a dime" states no value, yet it names the coin's identity and so does the recognition for the student. Wording such as "a small silver coin with a ridged edge" leaves that recognition for the student to perform.